An IT director at a manufacturer can already see how staff use Copilot in his Microsoft governance console. Meanwhile, the office staff chat in Claude Enterprise and the developers build on Claude Platform, and neither appears there.

Microsoft Purview's integration with the Claude Compliance API closes that gap. It surfaces insights from the Claude activity feed and chat conversations for use in Purview Data Security Posture Management and Audit. Activities across Claude Enterprise and Claude Platform become visible in one place, and Claude Enterprise users get the same visibility that Purview provides for Copilot and the broader Microsoft AI ecosystem.

One limit applies: for Claude Platform, the Compliance API supplies activity feed events only, not prompts or model responses. For Claude Enterprise, the Primary Owner enables the API from Organization settings > API, an access key is created, and the director follows the Microsoft Purview setup guide.